# Briefing: Claude's connectors and plugins for legal teams

**What was announced.** Anthropic announced in the Claude changelog that Claude now connects to legal software through more than 20 new MCP connectors and 12 practice-area plugins. The entry is headlined "Claude now connects to legal software with 20+ connectors and 12 plugins", and it is filed under the product Claude, the feature Plugins and the department Legal.

**The connectors.** An MCP connector, in this release, is a link between Claude and software that a legal team already relies on. Anthropic describes the range of the more than 20 connectors as running "from contract lifecycle systems and research platforms to document management and e-discovery."

**The plugins.** A practice-area plugin is a package of legal tasks built for a particular role. There are 12 of them, one per legal role, and according to Anthropic they package the tasks lawyers run most. The plugins sit on top of the connectors, so the release has two layers: connectors reach the legal software stack, and plugins form the role-specific layer above them.

**Availability.** Both the connectors and the plugins are open source, and both are available in Claude Cowork. On Enterprise, admins enable them in workspace settings.

**Numbers to remember.** The connector count is given as a lower bound, "more than 20", while the plugin count is an exact 12.